**Q: My OTLP collector runs as a sidecar on `localhost`, and the Claude apps gateway won't talk to it. Is there a switch, and what's the catch?**

The gateway's server-side request forgery (SSRF) guard blocks loopback by default. You can change that in the gateway's environment:

```
CLAUDE_GATEWAY_ALLOW_LOOPBACK=1
```

The effect is wider than one collector. It relaxes the loopback block for every operator-configured URL, and it also skips the boot-time warning that checks whether the pod can reach the cloud metadata endpoint. Allow loopback only when the Claude apps gateway must reach something there, such as a local-development identity provider or a sidecar collector like yours. The preferred fix is to give the collector its own internal address.